A form-filling tool serves gyms, salons and, lately, a physiotherapy chain whose intake forms list patients' injuries and treatments. The developer plans to send that chain's requests through the same Claude Platform workspace as everyone else's. His reasoning is that the records belong to the customer and that his company has already signed a health-data agreement with Anthropic.

Neither point helps if the workspace uses Enterprise Frontier Safeguards (EFS). EFS is not a HIPAA-eligible service, and a Business Associate Agreement (BAA) with Anthropic doesn't cover it. Protected health information (PHI) must stay out of any EFS workspace, and the rule applies equally to PHI that a company sends for its customers. The physiotherapy chain's forms therefore can't go to that workspace. A company whose customer traffic includes PHI plans how to split that traffic off before it accepts the EFS terms.